An architecture exercise in Anthropic's Founder's Playbook takes place before the founder opens Claude Code. The founder opens Claude and describes what is being built: the core problem it solves, the users it serves, and the scale realistically expected in the next six months. Claude is then asked to help define the architectural principles for the MVP (minimum viable product), the dependencies to avoid given the founder's constraints, and the tradeoffs consciously accepted. The output is saved as CLAUDE.md markdown file(s), which the guide calls the first artifact of the build and the one every subsequent session depends on.